# Troubleshooting Guide: Zoom Video SDK Virtual Microphone on Windows

The "Send Raw Audio" example in the Zoom plugin (anthropics/knowledge-work-plugins) lists four common problems with a virtual microphone, an object that feeds custom PCM audio into a Zoom Video SDK session. Match the symptom, then apply the fix that the example gives.

**Participants hear nothing.** The stated cause is that `startAudio()` was not called after the source was set. That call is required, and it is what fires the microphone's `onMicStartSend` callback.

```cpp
audioHelper->setExternalAudioSource(virtualMic);
audioHelper->startAudio();  // Required!
```

In this code `audioHelper` comes from `sdk->getAudioHelper()`, and `virtualMic` is the `VirtualMic` instance.

**Sound is choppy.** Inconsistent send timing is to blame. Keep to precise 20 ms intervals by sleeping only for the time left after each chunk, with `startTime` recorded at the top of the loop iteration:

```cpp
auto chunkInterval = std::chrono::milliseconds(20);
// ... send chunk ...
auto elapsed = std::chrono::steady_clock::now() - startTime;
std::this_thread::sleep_for(chunkInterval - elapsed);
```

**The sample rate is wrong.** This happens when 44100 Hz is used in place of 32000 Hz. Always choose 32000 Hz, for instance by passing `-ar 32000` to FFmpeg when preparing files.

**Volume is too high or too low.** The example attributes this to PCM amplitude that is out of range and says to normalize to ±32767. As a reference point, it marks this value as 50% volume:

```cpp
const double amplitude = 16000;  // 50% volume
```